**In a multiagent roster for Claude Managed Agents on Amazon Bedrock, do I always have to spell out a version for each agent I add?**

No. The beta API accepts three forms for a roster entry in a request (`BetaManagedAgentsBedrockMultiagentRosterEntryParams`): an agent ID string, a versioned agent reference (`BetaManagedAgentsAgentParams`), or `self` (`BetaManagedAgentsMultiagentSelfParams`).

A resolved roster entry does carry a concrete version. Its type, `BetaManagedAgentsBedrockMultiagentRosterEntry`, is a `BetaManagedAgentsAgentReference` object with `type` set to `"agent"`, a string `id`, and a numeric `version` in int32 format:

```json
{
  "type": "agent",
  "id": "<agent ID>",
  "version": 1
}
```